**I'd like to move my native Claude Code install to stable, but I rely on something in the version I have now and don't want to be rolled back. Is that possible?**

It is, using the `minimumVersion` setting. Background auto-updates and `claude update` both refuse to install a version lower than this value. Set it to the version you're currently running, switch the release channel to `"stable"`, and the native installation changes channel without dropping to an older build.

Keep its scope in mind: `minimumVersion` governs only what gets installed by updates. It isn't a startup check, so it doesn't prevent Claude Code from launching.